A TypeScript project that needs to call Claude with SigV4 authentication, AWS IAM access control and AWS Marketplace billing connects to Claude Platform on AWS. With `AWS_REGION` and `ANTHROPIC_AWS_WORKSPACE_ID` set in the environment, the client can be created without arguments. The class is `AnthropicAws`, and the package comes from `npm install @anthropic-ai/aws-sdk`.

```typescript
import AnthropicAws from "@anthropic-ai/aws-sdk";

const claude = new AnthropicAws();
```